**Q: New to Claude Managed Agents. The agent wants to run a tool and the event says `evaluated_permission` is `ask`. How do I say yes or no?**

Reply with a `user.tool_confirmation` event, sent through the Claude API's beta Send Events endpoint, `POST /v1/sessions/{session_id}/events`. Set `result` to `"allow"` to approve the pending tool execution or `"deny"` to refuse it. Set `tool_use_id` to the id of the event you are answering:

```json
{
  "events": [
    {
      "type": "user.tool_confirmation",
      "tool_use_id": "<id of the tool-use event>",
      "result": "allow"
    }
  ]
}
```

That event can be an `agent.tool_use`, an `agent.mcp_tool_use` or an `agent.custom_tool_use`, and it is one whose `evaluated_permission` is `ask`. The `tool_use_id` string must be 1 to 128 characters long.